Two secrets with nearly identical names sit in the vault of an event-planning app, and the developer can't be sure they weren't swapped during setup. Calls succeed with both, which proves nothing about where they land.

The Claude API reports the destination in the `anthropic-workspace-id` response header. The app has one workspace for end customers eligible for zero data retention (ZDR) and another with 30-day retention for those who aren't. To test the split, the developer sends one request through each workspace and checks that the header's value matches that workspace's ID.

Model choice matters for this test. Until ZDR access is on, the developer uses a model that doesn't require data retention, because a request through the eligible workspace to a model that the company's terms cover returns a `404` or `400` error until then.